**AWS profile name**, **AWS config directory**, **GCP credentials file path** and **Helper script** on the Enterprise Admin Console's **Connection** page can run a command on the computer of a developer using Claude Code, sometimes without asking. So can **OTLP headers helper script** on the **Telemetry & updates** page, and `hooks` and `statusLine` in the organization's JSON. For that reason, grant the Owner role, and any other access to the **Desktop 3P** pages, the **Claude Code** page or groups' policies, only to people you trust to run programs on developers' computers.